**Q: Am I right that updating the employment-legal plugin won't wipe out our leave records and investigation logs?**

That's right. Anthropic's Employment Counsel Plugin (`employment-legal` in anthropics/claude-for-legal) writes its leave register, investigation logs and expansion trackers to a version-independent path that survives plugin updates:

```
~/.claude/plugins/config/claude-for-legal/employment-legal/
```

The plugin's README lists this persistent data path among its prerequisites and attaches a warning to it. The files hold privileged and sensitive personnel information, so you should make sure the directory is backed up and access-controlled. The README leaves both of those steps to you.